**Q: Claude Code feels dumber than yesterday, and there's no error anywhere. Did Anthropic quietly swap the model on me?**

No. Claude Code doesn't silently change model versions. When answers seem weaker than you expect and no error is displayed, the usual cause is the state of the conversation, not the model.

Claude Code can move to a fallback model in a few defined cases. A configured `--fallback-model` shows up as a transcript notice. A switch on Amazon Bedrock or Google Cloud's Agent Platform, or an automatic model fallback, can be seen with `/model`.

Start with these checks: `/model` for the active model, `/effort` for the reasoning level, `/context` for how full the window is, and `/doctor` for oversized memory files and unused extensions.